Amara is building an internal admin tool for a fintech startup. Her form lets a teammate type the label that the team uses for a telemetry destination, such as "main metrics", and she wonders what belongs in the URL when the tool fetches that destination's workspaces from the Claude API.

The List Telemetry Destination Workspaces endpoint has a single path parameter, `destination_id`. It is a string holding the ID of the destination, which has the form `tdst_...`. It fills the placeholder in this path:

```
GET /v1/organizations/telemetry_destinations/{destination_id}/workspaces
```

Amara stores each destination's `tdst_...` ID next to the team's label and sends the ID, not the label. Paging options stay out of the path: `limit` and `page` are optional query parameters. The response lists that destination's workspace entries, newest first.